**If Claude picks its own amount of reasoning now, do I have any say over how much it thinks?**

You do. On models with adaptive thinking, such as Claude Opus 5 and Claude Sonnet 5, Claude decides how much reasoning each request needs, but you can combine adaptive thinking (`thinking.type: "adaptive"`) with the effort parameter to guide that decision.

The effort level acts as soft guidance for Claude's thinking allocation. It steers how much Claude thinks rather than fixing a number of tokens. It also takes the place of the manual token budget, `budget_tokens`, that you would otherwise manage, so effort is the control to reach for on these models.